**Keeping Cyber Verification Program grants separate**

The Cyber Verification Program (CVP) has three tiers: Defense Access, Red Team Access, and Specialized Access. An organization approved for more than one of them should handle each grant the way it handles any other privileged access. In practice, each grant belongs in its own workspace, role, or cloud account. For example, a Claude Console organization holding Defense Access and Red Team Access would assign them to two different workspaces.